When is it safe to revoke Anthropic's access to your own Google Cloud bucket? The end of writes is too soon, because Anthropic must still delete expired data and read stored data. Under customer-owned storage in the Enterprise Frontier Safeguards (EFS) beta, prepare by halting every pipeline that applies the setup file, since each `terraform apply` puts Anthropic's grants back. Then raise the retirement with Anthropic and hold off. The signal to proceed is confirmation from your Anthropic account team that Anthropic no longer uses the bucket.